A prompt that you keep retyping in Claude Code, such as a request to summarize today's work from git log for standup, can become a slash command. You then type `/name` to run it instead of writing it out again. Claude Code calls this reusable prompt a skill, and it is stored as a `SKILL.md` file in the directory `.claude/skills/<name>/`.